An approved custom tool call in Claude Managed Agents takes two client events, and a rejected one takes just the first. The first event records the decision that the client obtained, held here in the boolean `approved`:

```typescript
await client.beta.sessions.events.send(session.id, {
  events: [{
    type: "user.tool_confirmation",
    tool_use_id: event.id,
    result: approved ? "allow" : "deny",
  }],
});
```

After an approval, the client runs the tool and sends the output in its own `user.custom_tool_result` event. After a rejection, the tool is left unrun. This sequence, shown with the TypeScript SDK's beta method, is the handling for an `agent.custom_tool_use` event whose `evaluated_permission` is `"ask"`.